# Design note: delivering AWS sign-in keys to Claude Desktop on 3P

**Decision to make.** Claude Desktop on 3P (third-party inference) can receive settings from an MDM profile, the local configuration file, the Enterprise Admin Console or a bootstrap server. For certain AWS keys, the delivery channel determines whether users must approve the value.

**Keys in scope.** Our standard Amazon Bedrock deployment sets these strings, among others:

- `inferenceBedrockSsoRegion`, the home region of IAM Identity Center (since 1.6259.0).
- `inferenceBedrockSsoAccountId`, the 12-digit ID of the AWS account assigned to users in IAM Identity Center (since 1.6259.0).
- `inferenceBedrockAwsCliPath`, labeled **AWS CLI path**, an absolute path to the `aws` executable (since 1.13576.0). Without it, the executable is located on PATH.

**The rule.** All three carry the "Consent required" label, as do `inferenceBedrockSsoStartUrl`, `inferenceBedrockSsoRoleName`, `inferenceBedrockProfile` and `inferenceBedrockAwsDir`.

| How the value arrives | Approval |
| - | - |
| MDM profile | None needed |
| Local configuration file | None needed |
| Enterprise Admin Console | None needed |
| Bootstrap server whose address was set by machine-scoped device management | None needed by default |
| Any other bootstrap server | Applies only after the user approves it, by default |

The `trustBootstrapDelivery` key overrides the default for bootstrap delivery.

**Outcome.** We set these keys in the MDM profile, so they apply without user approval. If the deployment moves to the Bedrock Mantle provider, we drop them, because Mantle authenticates with a bearer token and ignores all seven keys named above.